**I've used the Claude API for a while with single Messages calls, and I'm now writing the code that collects the output of a batch job. Where do I fetch that output, and what format should my parser expect?**

Call the Retrieve Message Batch results endpoint, filling in the ID of your Message Batch (the group of Message creation requests you submitted):

```
GET /v1/messages/batches/{message_batch_id}/results
```

The Claude API streams the results back as a `.jsonl` file, so build your parser around a streamed `.jsonl` response. Note the `/results` suffix. Without it, `GET /v1/messages/batches/{message_batch_id}` is the Retrieve a Message Batch endpoint, which is idempotent and can be used to poll for completion. Its response carries a `results_url` field, and a request to that URL gives access to the batch's results.